**Pairing session: why a first Claude call in Rust would not build**

Ines had written her first request with the Anthropic Rust SDK, the `anthropic` crate that Rust programs use to call the Claude API, and asked Marek to look at the compiler errors.

Marek checked the toolchain first, since the SDK needs Rust 1.94.1 or later and its documented samples are written for the latest stable release. The version was fine, but the project had only run `cargo add anthropic`. "The calls are async," he said, "so add the Tokio runtime too: `cargo add tokio --features macros,rt-multi-thread`."

One error remained. Her builder chain lacked a required parameter, and in this SDK such an omission is a compile failure. `MessageCreateParams::builder()` offers one method per parameter, so they filled in the chain and ended with this program:

```rust
use anthropic::{
    Client,
    types::messages::{MessageCreateParams, MessageParam, Model},
};

#[tokio::main]
async fn main() -> anthropic::Result<()> {
    let client = Client::from_env()?;

    let params = MessageCreateParams::builder()
        .model(Model::ClaudeOpus5_6)
        .max_tokens(1024)
        .messages([MessageParam::user("Hello, Claude")])
        .build();
    let message = client.messages().create(params).await?;
    println!("{}", message.text());
    Ok(())
}
```

Ines asked about the two question marks. Marek pointed to the signature: `main` returns `anthropic::Result<()>`, which lets the `?` operator follow both the client construction and the awaited `create` call. If both succeed, `message.text()` supplies the reply's text for printing. He added that `params` and `message` are typed values, like every request and response in the library.

Before they committed, Marek left a comment for whoever upgrades the crate: the Rust SDK is in beta, and until version 1.0 even a minor release can contain breaking changes.